A Claude Enterprise organization reading `GET /v1/organizations/analytics/summaries` (Get Activity Summaries in the Claude API, `read:analytics` scope) may find more Claude Tag users than it has assigned seats. This can happen because Claude Tag activity is measured per distinct Slack user, whether or not that person has linked a Claude account. Values above `assigned_seat_count` or `daily_active_user_count` are therefore possible in `claude_tag_daily_active_user_count`, `claude_tag_weekly_active_user_count` and `claude_tag_monthly_active_user_count`.